**When auto mode's classifier model is unavailable**

Auto mode in Claude Code depends on a model that classifies the actions it checks before approving them automatically. If that model is unavailable, no decision comes back, and the action gets no automatic approval. The resulting message names both the classifier model and the tool involved, filling in the two placeholders below:

```text
<model> is temporarily unavailable, so auto mode cannot determine the safety of <tool> right now. Wait a moment and then try this action again.
```

Other classifier failures, such as an unparseable response, produce different messages.